**Walkthrough: twelve requests a minute, and still a 429**

A researcher sends book-length manuscripts to the Claude API for chapter summaries. The script makes only twelve calls a minute, yet some of them return HTTP 429 with the type `rate_limit_error`.

*Step 1: consider every limit.* The Claude API limits requests per minute (RPM), and it also limits input tokens per minute (ITPM) and output tokens per minute (OTPM). Exceeding any of them produces a 429. A few very large prompts can exceed ITPM while the request count stays small, and long replies can do the same to OTPM.

*Step 2: print the rate-limit headers.* Headers that match `anthropic-ratelimit-*-limit` state the limits, and headers that match `anthropic-ratelimit-*-remaining` state the quota that is left. In this Python helper, `headers` is a mapping of the response's header names to values.

```python
def show_limits(headers):
    for name, value in headers.items():
        key = name.lower()
        if key.startswith("anthropic-ratelimit-") and key.endswith(("-limit", "-remaining")):
            print(name, value)
    print("retry-after:", headers.get("retry-after"))
```

Comparing each remaining value with its limit shows which allowance the manuscripts are draining.

*Step 3: read the wait.* The last line prints `retry-after`, whose unit is seconds. If it shows 30, the script should pause for 30 seconds before it sends that manuscript again.

*Step 4: handle the missing header.* When the helper prints `None` for `retry-after`, the researcher should consider a different cause. A 429 raised because the usage tier's monthly spend cap was reached arrives without that header, and resending the request keeps failing until access resumes. A loop that substitutes a default pause in that case would only repeat the failure.